**Agent view's dispatch target and mouse hover (Claude Code v2.1.225)**

The dispatch target in Claude Code's agent view (`claude agents`, research preview) is the directory where the next dispatched session starts. With the session list grouped by directory, v2.1.225 made hovering the mouse over a row highlight it without changing that target. Selecting a row with the arrow keys or a click continued to change it. Before the release, moving the mouse over a session in another project silently changed the directory in which the next session started.